**Q: Is Claude Code's recurring work limited to running on a timer?**

No, a schedule is one of three triggers. With the recurring-work feature, which is in beta, you save a prompt, your repositories and your plugins once. Claude Code then runs them in the cloud on a schedule, from an API call, or when a GitHub event fires. Every run is a full Claude Code session, which means that you can open it, follow it and steer it.